Step 2 of the DCF (discounted cash flow) command in the financial-analysis plugin of anthropics/financial-services, Anthropic's GitHub repository, is the comparable company analysis. Using the comps-analysis skill, Claude is told to identify 4-6 comparable public companies and to pull their operating metrics: revenue, EBITDA, margins and growth. It then pulls valuation multiples, namely EV/Revenue, EV/EBITDA and P/E (EV is enterprise value), and calculates a statistical summary consisting of the median and the 25th/75th percentiles.